**Which model gains least from the recommended wait answer?**

Claude Fable 5 does. With async tools on the Claude API, answering a wait call with the recommended text raises the chance that Claude's reply or report reaches the application, but the benefit is smaller on that model than on the others. A tool that sends the user a message improves the chance too. Developers on Claude Opus 5.5 or Claude Sonnet 5.5 find user-facing progress updates covered in those models' prompting guides. A sample that isn't tied to one model is the send-to-user tool in Prompting Claude Fable 5.